Someone looking to get Claude certified will find a short instruction on the page where Anthropic presents its Claude partner programs, claude.com/partners. It reads, "Check out Anthropic Academy to get Claude certified." For Claude certification, then, the destination that the partners page names is Anthropic Academy.